Four responsibilities fall on anyone who writes an agent loop against the Messages API: tracking the history array, executing tool calls and returning their results, setting up somewhere to run code the agent generates, and judging when the work is complete. A session, the stateful resource that runs the agent, can absorb these duties. It keeps the history, runs built-in tools in its own sandbox, and emits an idle event at the end. That arrangement is Claude Managed Agents, in beta, where only custom tools still execute in your client.